On Monday, Oleg's company swapped its Claude Code plugin marketplace for a new one that carries the same name. Oleg, a mobile developer, had earlier entered options and secrets for a plugin from the old marketplace. He is about to dig through his notes and retype everything.

He may not have to. When an organization replaces a plugin marketplace with one of the same name, Claude Code sets those options and secrets aside. The shell command `claude plugin restore-set-aside`, which requires Claude Code v2.1.321 or later, either restores them or deletes them:

```bash
claude plugin restore-set-aside formatter@my-marketplace
claude plugin restore-set-aside formatter@my-marketplace --discard
```

The first form restores and the second deletes. Restoring lets any plugin installed under that `name@marketplace` id read the values, including a plugin from the replacement marketplace, so Oleg should restore only if he wants that.